Adaptive thinking sizes Claude's reasoning from two judgments: how complex the input is, and whether reasoning would make the answer better. On Claude Platform, a factual question may come back with no thinking block, whereas a multistep problem draws a long one. One test at the default effort showed the spread, with 0–6 thinking tokens for a question about a capital city and 90–163 for a pricing problem with two options.